`client.Beta.Agents` is where the Anthropic Go SDK places the beta Managed Agents API for agents. Both `Beta` and `Agents` start with a capital letter, and neither is followed by parentheses. Event types for Managed Agents in the Go SDK are named `BetaManagedAgents*`, meaning that they all open with that prefix.

```go
client.Beta.Agents
```